Anthropic's webinar "The State of Cybersecurity," scheduled for Nov 5, 2026, listed among its topics how to update a security program for faster attacks. The announcement named two levers under that heading. One was SLAs (service-level agreements), and the other was incentives that encourage teams to scan for vulnerabilities. The briefing was aimed at CISOs (chief information security officers) and security leaders.